**New to this. With server-side fallback turned on, am I guaranteed an answer from some Claude model?**

No guarantee comes with it. Here is the sequence for this beta Messages API feature (`server-side-fallback-2026-07-01`). Your app sends a request containing the `fallbacks` field to the model you requested. If that model declines, the API passes the same request on to the fallback model. When the fallback model answers, its reply goes back to your app. When it declines as well, your app receives the last refusal. So check `stop_reason` on every response: the value `refusal` means that no model answered. A `fallback_message` entry in `usage.iterations` tells you that a fallback model ran, whichever way it ended.